Two events end the pause that follows when an organization hits its tier's monthly spend cap on the Claude API: the clock reaching 00:00 UTC on the first day of the next month, or the organization getting a higher limit sooner, such as through a move to a higher usage tier. Sending the request again is not one of them. Every repeat attempt fails while usage is paused, and that includes the attempts made by the Claude SDK's automatic retries.